Handing off the setup of Claude in a single Slack channel calls for a narrower tool than handing off Claude Tag administration in general. On the Enterprise plan, broad delegation goes through the **Claude Tag Admin** permission in a custom role. For just one channel, you name a member of your Claude organization, who needs no Owner role, as that channel's channel manager, and you repeat the step for each further channel.